**Worked example: taking inventory of WIF resources with the Claude Python SDK**

A platform team set up Workload Identity Federation (WIF) in the Claude Console using the **Connect workload** wizard and now wants it under infrastructure as code. The recommended route is to enumerate what exists through the Admin API and import it into state, leaving the originals in place. With an `org:admin` OAuth token available, the inventory covers service accounts (identities that federated tokens act as), issuers (registered OIDC providers) and rules (bindings between the two):

```python
client = anthropic.Anthropic()

for service_account in client.organization.service_accounts.list(limit=20):
    print(f"{service_account.id}: {service_account.name}")

issuers = client.organization.federation.issuers.list(limit=20)
for issuer in issuers:
    print(f"{issuer.id}: {issuer.name}")
    rules = client.organization.federation.rules.list(issuer_id=issuer.id)
    for rule in rules:
        print(f"  {rule.id}: {rule.name}")
```

The result of each `list` call goes straight into a `for` loop. Suppose the output shows one unused service account and one unused issuer. The team archives both and confirms through the `archived_at` field on each returned object:

```python
account = client.organization.service_accounts.archive(
    "svac_01ABCDEFabcdef0123456789XY"
)
print(f"archived_at: {account.archived_at}")

issuer = client.organization.federation.issuers.archive(
    "fdis_01ABCDEFabcdef0123456789XY"
)
print(f"archived_at: {issuer.archived_at}")
```

Teammates on other tooling reach the same resources under slightly different names. Go and C# code uses `client.Organization.ServiceAccounts`, `client.Organization.Federation.Issuers` and `client.Organization.Federation.Rules`, while TypeScript code finds service accounts at `client.organization.serviceAccounts`. From a terminal, the commands are `ant organization:service-accounts`, `ant organization:federation:issuers` and `ant organization:federation:rules`.